**Capturing current and previous tunnel logs on Helm**

When a Claude Enterprise MCP tunnel deployed with Helm is compromised, the engineer who runs the stack captures its current and previous logs, from all containers and with timestamps, in one minute at most. A shell loop over `kubectl logs` does it by toggling `--previous` and selecting the label `app.kubernetes.io/instance=mcp-tunnel`. The command assumes the install name `mcp-tunnel`:

```bash
for p in false true; do
  (umask 077; kubectl logs -n mcp-tunnel -l app.kubernetes.io/instance=mcp-tunnel --previous=$p \
    --all-containers --prefix --timestamps --tail=-1 --ignore-errors --request-timeout=20s >> ~/tunnel-logs.txt)
done
```